**I've got a big, messy refactor ahead. Is there a way to see how Claude intends to tackle it before it changes anything?**

Start the session in **Plan**, a permission mode (settings key `plan`) in the Code tab of Claude Desktop. Claude explores by reading files and running commands, then proposes a plan before beginning the work, which lets you review the approach first.

For complex tasks, the recommended flow has three steps. Begin in Plan, approve the plan Claude offers, then switch modes to carry it out. Pick Accept edits if you trust the file changes and want speed, or Manual if you want to accept or reject each change. Note that selecting Plan applies to that session only.